Claude in Microsoft Foundry offers fast mode for Claude Fable 5.2 on deployments hosted on Anthropic. On this platform, fast mode has a model ID of its own, `claude-fable-5-2-fast`. Send requests to a deployment of that model, and leave the `speed` parameter out of them. This differs from the Claude API, where a Messages API request to Claude Fable 5.2 enables fast mode with `speed: "fast"`.